The `--new-deal` flag on the Corporate Counsel Plugin's cold-start command runs per-deal setup, and it applies to the M&A module only.

```
/corporate-legal:cold-start-interview --new-deal
```

The same command in Anthropic's `corporate-legal` plugin also accepts `--module [m&a | board | public | entities]`, whose four values correspond to the plugin's practice areas: M&A, Board & Secretary, Public Company and Entity Management.